A product manager at a healthcare scheduling vendor has to tell his engineers which Zoom documentation to trust. One of them has been reading a downloaded API description from 2018, and he wants somewhere current to check endpoints and follow changes.

The OpenAPI reference in the partner-built Zoom plugin for Claude (anthropics/knowledge-work-plugins) says to use Zoom's official reference for the most up-to-date API documentation, and it gives two addresses. The REST API Reference is at https://developers.zoom.us/docs/api/rest/reference/zoom-api/methods/, and the API Changelog is at https://developers.zoom.us/changelog/. The downloadable OpenAPI specs are a weaker guide: the Zoom API v2 spec is deprecated, was last updated in November 2018, and covers about 103 of Zoom's 600+ endpoints. He can point the team to the REST API Reference and the changelog instead.